**Q: I see the sound wave button in the Claude app but honestly can't picture when I'd use it. What do people talk to Claude about?**

That button starts voice mode, a beta feature in which you speak to Claude and hear it reply. It suits moments when your hands are busy. Five uses stand out:

- **Daily planning:** get a briefing on what's coming up while you get ready.
- **Learning:** explore a new topic while commuting, exercising, or doing chores.
- **Creative thinking:** develop ideas out loud when typing would slow you down.
- **Preparation:** rehearse an interview or an important conversation through natural dialogue.
- **Capturing ideas:** talk through a thought as soon as it arrives, wherever you are.

Voice mode is on all plans and is built to work best from your phone.